When the booking service behind Chiara's hotel tool rejects a request, the caller sees only a cryptic failure. She wants it to learn whether the ID was wrong, access was refused or requests came too fast.

The Node/TypeScript MCP server guide in the mcp-builder skill of anthropics/skills says to provide clear, actionable error messages. It covers v1 of `@modelcontextprotocol/sdk` and is only for projects already on v1. Its `handleApiError(error: unknown): string` function checks `error instanceof AxiosError` (the axios library's error type) and, when a response exists, switches on the HTTP status:

```typescript
if (error instanceof AxiosError) {
  if (error.response) {
    switch (error.response.status) {
      case 404:
        return "Error: Resource not found. Please check the ID is correct.";
      case 403:
        return "Error: Permission denied. You don't have access to this resource.";
      case 429:
        return "Error: Rate limit exceeded. Please wait before making more requests.";
      default:
        return `Error: API request failed with status ${error.response.status}`;
    }
  }
}
```

Any status other than 404, 403 or 429 is reported by its number.